**BetaComplianceReviewActor**

`BetaComplianceReviewActor` is a type in the review part of Anthropic's beta Compliance API, which serves messages that Anthropic flagged for an organization to review. It states who a message is attributed to. The type is a union, so a value takes one of four forms:

```
BetaComplianceReviewActor = BetaComplianceReviewUserActor or BetaComplianceReviewAPIActor or BetaComplianceReviewServiceAccountActor or BetaComplianceReviewFederatedActor
```

As the names show, the four cover a user actor, an API actor, a service account actor and a federated actor.